**I'm new to anthropics/commerce-agents and want to take the merchant agent on Managed Agents toward production. I assumed `docs/safety.md` is the place that tells me what to change in the MCP server before going live. Is it?**

Not quite, because two documents split that job. `docs/safety.md` documents what the merchant MCP server enforces. The change that a production deployment makes is described elsewhere: in the identity section of the server's own README, under `merchant-agent/managed-agents/merchant-mcp-server/`.

The merchant MCP server is the reference server you host between the Anthropic-hosted agent and your back-office systems. It stages every change and applies one only once the platform's approval prompt has been answered. Read `docs/safety.md` to learn its enforcement, then the README's identity section for the production change. The repository also leaves business rules, authorization, and compliance to the deployment.